To have Claude send a Slack message from Claude Code, or answer inside one particular Slack thread, a developer connects a server that uses the Model Context Protocol (MCP), the protocol through which Claude Code reaches external services. Posting messages and replying to specific threads are the abilities provided by the existing server named slack-mcp.